`Unused API key` is a line that can appear on the **Status** tab of `/status` in Claude Code. It reports that the current session isn't using the key stored in the `ANTHROPIC_API_KEY` environment variable. If that key is your credential for an LLM gateway (your organization's proxy to the model provider), open `/config` and turn on the **Use custom API key** option.